A software company at `example.com` opens a European office whose staff use `eu.example.com` addresses. The developer who maintains its access report sees no new account-level entries for that office.

The Compliance API Activity Feed records account-level activities, such as `user_logged_out` and `trusted_device_enrolled`, only for members on domains the parent organization has verified. Subdomains count on their own, so verifying `example.com` leaves `eu.example.com` uncovered.

The fix is to verify the subdomain through the **Verify your domain(s)** step in [Set up single sign-on (SSO)](https://support.claude.com/en/articles/13132885-set-up-single-sign-on-sso). Recording begins at verification, and earlier activity is not backfilled. Members on a domain that cannot be verified, such as `gmail.com`, remain unrecorded. If the parent organization requires SSO, the newly verified domain will require it too, for the same products.